**Q: I've built plugins before, but I want to confirm how Claude for Healthcare divides things up. What's the difference between its skills, agents and workflows folders?**

All three sit inside `plugins/healthcare/` in the anthropics/healthcare repository, next to the `.mcp.json` file that references the plugin's MCP (Model Context Protocol) servers.

The `skills/` folder holds procedures that Claude reads. The `agents/` folder holds specialists for narrow judgments. The `workflows/` folder holds pipeline jobs, which are run with this command:

```
/workflows
```

Put briefly, a skill in Claude for Healthcare is a procedure, an agent is a specialist with a narrow judgment to make, and a workflow is a pipeline job.